Every deck that leaves Jun's advisory firm must follow the house look. As the associate who finishes client presentations, he spends evenings moving content from Cowork into the company's slide designs and describing those designs to Claude again for each new deck.

Anthropic's financial services plugins for Cowork include a command for this purpose:

```
/ppt-template
```

Using `/ppt-template` teaches Claude a firm's branded PowerPoint layouts. It is one of the ways to customize the plugins, which are meant as starting points, alongside editing skill files to add the firm's terminology, processes, and formatting standards. Jun needs the plugins installed first: he adds `https://github.com/anthropics/financial-services` as a Cowork marketplace and begins with the financial analysis core plugin. Any AI-generated financial analysis in his slides should be reviewed by a qualified professional before it informs decisions.